**MCP tunnel, Claude Enterprise, Argo CD. I deleted the leftover `mcp-tunnel-setup` objects after a failed sync. One won't go away, and I'm worried the next sync will fail too.**

An object that survives the delete needs its Argo CD finalizer taken off. Open it, for example with `kubectl edit`, and remove `argocd.argoproj.io/hook-finalizer` from it.

Once the leftovers are gone, start a new sync. You may see it fail right away with the very message that the first sync produced. In that case, sync one more time. All of this assumes that you have already corrected the original error from the setup Job's log, since clearing the failed sync is the step that follows the fix.